GitLab Orbit maps a team's code, work items, pipelines and deployments, according to GitLab's listing on the Claude Marketplace. The listing says this mapping lets agents act on real lifecycle context instead of guesswork, and it claims the result is less rework. It presents the capability under the line "Keep agents grounded in your context."